**`view` with a file path and with a directory path**

`view` serves both files and directories in Claude's text editor tool (`str_replace_based_edit_tool`, Claude Messages API). The two inputs below have the same `command` and differ only in `path`. The first asks for the contents of a file:

```json
{"command": "view", "path": "primes.py"}
```

The second asks for a listing of a directory:

```json
{"command": "view", "path": "src/"}
```

The developer's application extracts the path, then either reads the file or lists the directory, and returns the outcome to Claude.